**Predict the result: four variations on one usage query**

Each exercise changes one thing in a request to `GET /v1/organizations/analytics/usage`, the token and request count endpoint of Claude Platform's Usage and Cost Analytics API (beta). The base request covers seven days and groups by `model`, and three models were used.

**1. No `time_bucket_width` is sent. How many rows?** Three. The parameter has no default, so each `group_by[]` combination becomes one row totalling the entire range. Fields for dimensions left ungrouped, such as `workspace_id`, `api_key_id`, `service_tier`, `product` and `actor`, come back `null`. Up to five dimensions could be grouped at once.

**2. `time_bucket_width=1d` is added. What else changes?** `ending_at` is now mandatory alongside `starting_at`, which every request needs. Rows are split by day, and a bucket with nothing in it produces no row. They are not chronological unless you ask: `order_by` ranks largest first, and `order_by=time` yields a series that opens with the newest bucket. `order=asc` starts it from the oldest.

**3. The range begins at 14:37 UTC. Where does it really begin?** Both ends are rounded down. Without a bucket width the start becomes 14:00, and with `1d` buckets it becomes that day's UTC midnight. The reads from exercises 1 and 2 would then cover different periods. Placing both ends on UTC midnight gives a boundary that neither read moves.

**4. The width becomes `1m`. Is one request enough?** No. Minute buckets limit a request to 24 hours, so seven days take seven requests. The cap in the other cases is 31 days.